**Percentages make my eyes glaze over. Can you show me the self-employment tax calculation from the tax-season-organizer skill with dollar amounts?**

Anthropic's Small Business plugin includes a worked example in that skill, using an illustrative net profit of USD 80,000 and 2025 tax-year rates:

```
Net profit:      USD 80,000
SE tax base:     USD 80,000 × 92.35% = USD 73,880
SE tax:          USD 73,880 × 15.3%  = USD 11,304
Deductible half: USD 11,304 ÷ 2      = USD 5,652
```

Multiplying the profit by 92.35% gives the base for self-employment (SE) tax, USD 73,880. Applying 15.3% to that base produces SE tax of USD 11,304. Half of that amount, USD 5,652, is deductible and reduces taxable income. The USD 80,000 is only a sample figure.